Organization-wide reach and no removal by the Primary Owner are two points Anthropic attaches to business associate agreement (BAA) coverage for Claude Code and Claude Cowork running on members' own computers. On a HIPAA-ready Claude Enterprise plan, the Primary Owner is the person who puts the setup in place, yet that role cannot take it away, and the entire organization falls under it. The setup in question is the HIPAA configuration.